**A request that requires two tools in order**

Checking that Claude can combine tools calls for a request that no single tool satisfies. Claude Academy's Vertex AI course uses one that demands a date calculation followed by a reminder. During the Python demonstration, Claude described its plan, obtained June 27, 2050 from `add_duration_to_datetime`, and passed that date to `set_reminder`. The prompt that produced this sequence was: "Set a reminder for my doctors appointment. Its 177 days after Jan 1st, 2050."